**Retracing Anthropic's path to the keys**

To find out whether signing keys are behind a failed Claude Platform token exchange, follow the route that the issuer's mode prescribes. Keys you registered yourself (`inline`) involve no fetch, so verify that the identity provider hasn't rotated since then. A directly registered address (`explicit_url`) is tested by requesting that JWKS URL. With `discovery`, request `<jwks.discovery_base or issuer_url>/.well-known/openid-configuration` using public HTTPS on port 443, then make sure its `jwks_uri` resolves. Workload Identity Federation troubleshooting calls this step checking JWKS reachability.